Normalization and rewritten code are two matching rules of Claude Code PR attribution, the process that compares a merged pull request's added lines with Claude Code sessions for contribution metrics (public beta, Claude for Teams and Claude for Enterprise). Under normalization, lines still match when their only differences are extra whitespace, quote style, or letter case. Under the rewritten code rule, a line that developers changed by more than 20% is not attributed to Claude Code.